The same 5xx status leads to different handling depending on the call. For an ordinary Claude API request from Rust, it is one of the failures tried again up to twice by default, three attempts in total, alongside 408, 409, 429, timeouts and connection errors. For certain create methods, where a repeat could duplicate a resource, only a 429 or an inability to connect triggers another try. `client.messages().batches().create()` is one such method under the automatic retry behavior of the beta Anthropic Rust SDK.